Sign-in tokens and the shared package environment stay in one place in the closed Claude Science desktop app, no matter where the data directory for a member's work points. That place is the default data folder, found at `%USERPROFILE%\.claude-science\` on Windows and `~/.claude-science/` on macOS and Linux. When no other data directory has been set, the member's work is stored in that folder too.